**What is billed for input when a Claude prompt is cached**

Input charges on a cached Claude API request cover tokens written to the cache, tokens read back from it, and uncached tokens billed as regular input. The count of markers in the prompt does not appear among those items. A developer deciding between one marker and four pays according to how much content gets written and read, because a `cache_control` breakpoint in prompt caching carries no fee of its own.